`description` is an optional body parameter of the beta Claude Tag Create Bundle request, `POST /v1/organizations/claude_tag/bundles`. It says what the Bundle is for, a Bundle being a named set of access that Claude can use in a Slack channel or workspace. The parameter accepts a string of up to 2,000 bytes (UTF-8) or null. Leading and trailing white space is removed, and a null or blank value leaves the Bundle with no description.